**Access to the Claude directory submissions dashboard**

The submissions dashboard at claude.ai/directory/manage uses the same access as submitting a connector to the Claude directory, so the plan and role requirements for submitting also apply to it. That one level of access covers everything the dashboard offers: viewing submissions, viewing metrics, reading reviewer feedback, editing listings and submitting listings.